On his first day with an inherited billing service, Okechukwu wants Claude Code to look around the repository and work out how invoices are generated. He has been opening every prompt with "just explore for now" and would like a setting that is meant for this stage.

Claude Code has a permission mode for exploration, named `plan`. Permission modes control how Claude Code approves tool calls. In `plan` mode, Claude reads files and runs shell commands to explore, as the session allows. Okechukwu will find it under the label Plan, both in the CLI and in the VS Code extension. If he expects to spend the week studying the code, he can set `defaultMode` to `plan` in a Claude Code settings file so that new sessions open in that mode.